**Add a Telemetry Destination Workspace (Claude API)**

Add a Telemetry Destination Workspace is a Claude API endpoint that puts a single workspace on the workspace list of a telemetry destination. It is called with the POST method at this path:

```
POST /v1/organizations/telemetry_destinations/{destination_id}/workspaces/{workspace_id}
```

Both the destination and the workspace are named in the URL, so each call handles one workspace. Whether that workspace's spans begin or cease flowing to the destination depends on whether the list is under `include` or `exclude`.